Some features can be used while they are still experimental and outside the standard Claude API, provided the request asks for them explicitly. Per-message effort shows how this works: a `system` message carrying `output_config.effort` on a supported model such as Claude Opus 5.6 needs the value `mid-conversation-output-config-2026-07-01`, and without it the Messages API returns a 400 error. The opt-in mechanism that unlocks such features and new model capabilities is the beta header.